Sign in with Claude's status on Claude Platform is Beta Service, meaning prerelease software. While the beta lasts, its endpoints, parameters and behavior can change, and it might not be suitable for production use. It is provided under your agreement with Anthropic, for example the Commercial Terms of Service, and under the Service Specific Terms.